Carlos, a data engineer, uploaded a third-party workflow to his company's Claude Enterprise organization, and it was stopped as harmful. He believes the verdict is wrong and is hunting for a button that lets him use it anyway.

The block comes from **Skill and plugin security scanning**, an Enterprise feature in which Claude checks third-party skills and plugins that users upload or edit for malicious content before they can run. A skill with malicious content is blocked and can't be used. Having uploaded the skill doesn't give Carlos the right to lift the block. The person who uploaded a blocked skill can't override it unless they are an Owner, a Primary Owner, or have a role with the Libraries permission set to "Can manage." Carlos is a regular member with none of these, so he can't override the block himself.